The MCP Registry API Specification is an OpenAPI spec for Model Context Protocol (MCP) registries. It defines how a registry exposes metadata about MCP servers. Its reach is not limited to the official MCP Registry: it describes how any registry, whether official or private, presents server metadata. The specification is within the scope of the MCP Registry Working Group.